Browser conversations with Claude that run on the user's own machine have two origins: a saved prompt running on a schedule (a scheduled shortcut), or the side panel version known as the classic side panel. Unless the organization has HIPAA readiness enabled or zero data retention (ZDR) is in effect for the sessions, they are captured as local sessions. Claude Enterprise organizations fetch them from the Compliance API at `/v1/compliance/apps/sessions/local`, where the Claude in Chrome extension's sessions carry the `product_surface` value `claude_in_chrome`.